**Token refresh and the signing algorithm setting in sign-in with Claude**

A refresh, the token request with `grant_type` set to `refresh_token`, follows the app's ID token signing algorithm setting. In signing in with Claude, a beta service on Claude Platform, that setting is ES256 unless the app is switched to RS256 in the Claude Console. After a switch takes effect, the ID token returned by a refresh is signed with the new algorithm. This holds even for people whose sign-in happened before the switch.